An accounting firm has a bot that types invoice data into an old desktop program with no programming interface. The developer is preparing to run it on Claude Fable 5.2 in Microsoft Foundry and needs to know what to declare so that the model can drive the screen.

Computer use is the feature for operating software this way. With Claude Fable 5.2 anywhere other than Amazon Bedrock, the thing to declare is the computer use toolset, `computer_toolset_20260801`. Her existing code, written for Claude Fable 5.1, declares the earlier `computer_20251124` tool, so she replaces that declaration with the toolset.

The swap is required in her case. Claude Fable 5.2 returns a 400 error for `computer_20251124` on all platforms but Amazon Bedrock, and Microsoft Foundry isn't exempt. She makes the change alongside the model ID update to `claude-fable-5-2`.